"Modernization fails quietly," argues the README of the Code Modernization plugin for Claude Code: rewritten code can satisfy the existing tests while behaving differently on inputs that no one considered. For that reason the plugin rests its proof on script-checkable evidence and sets the model's opinion aside. The command that gathers this evidence is `modernize-verify <name>`. It follows a build, is best started in a fresh session, and repeats the work itself without relying on the build's notes.